**No setup token available for the deployment**

Some Claude Enterprise MCP tunnel deployments can't hold a setup token, and others have no access to `api.anthropic.com`. Either limit rules out letting the stack add a certificate authority (CA) with the Owner's token. Provided the CA key is allowed to sit in the deployment, the engineer creates the CA and uses the option named **Your own CA**. If the key must stay out, **Your own server certificate** applies first.